**The parallel-call agentic loop in Python (Claude Messages API)**

The parallel-call agentic loop serves responses that may request several tools at once. Each pass starts with an empty `tool_results` list, adds one `tool_result` per `tool_use` block, appends the assistant turn and the collected results to `messages`, and requests the next response. `client` is `anthropic.Anthropic()`, `tools` holds your definitions, `run_tool` is your dispatcher function, and `response` comes from a first `client.messages.create` call.

```python
while response.stop_reason == "tool_use":
    tool_results = []
    for block in response.content:
        if block.type == "tool_use":
            tool_results.append(
                {
                    "type": "tool_result",
                    "tool_use_id": block.id,
                    "content": json.dumps(run_tool(block.name, block.input)),
                }
            )

    messages.append({"role": "assistant", "content": response.content})
    messages.append({"role": "user", "content": tool_results})

    response = client.messages.create(
        model="claude-opus-5-6",
        max_tokens=1024,
        tools=tools,
        messages=messages,
    )
```